**Decision guide: is a language migration worth starting?**

These questions follow Anthropic's July 16, 2026 guide to running large code migrations with Claude Code.

**Has the landscape changed since the initial build?** Anthropic names three triggers: a known trade-off has become limiting, a better approach has emerged, or the original ecosystem is shrinking. Bun illustrates a changed situation. Co-founder Jarred Sumner picked Zig for C-level performance with radical simplicity, ideal for a solo founder "writing Bun in 1 year in a cramped Oakland apartment pre-LLM," and that simplicity carried known tradeoffs. By 2026 Bun's CLI had over 10 million monthly downloads and extensive use within Claude Code.

**Is there a specific pain to point to?** The case no longer has to be existential. A year of memory-bug patches in the changelog can justify a migration, and so can one chronic bottleneck. For Mike Krieger, co-lead of Anthropic Labs, it was the compile step. His team's internal tool ships as a single binary, which took roughly eight minutes per platform to build with the Python toolchain, a 30-minute wait across the build matrix on every release. After the TypeScript port, compiling took about two seconds, startup was 6x faster, and a separate deployment pipeline was retired.

**Does the benefit cover the cost?** A justifiable business case is still required. Anthropic says million-line migrations no longer cost $3 to $4 million in engineering resources over four years, but they still cost tens to hundreds of thousands of dollars or more.

**What happens if it fails?** Engineers once risked maintaining two parallel codebases for quarters or years, and reaching only 90% parity left a bigger headache than they began with. Anthropic says the worst case now is deleting the branch and trying again.